A journalist conducts interviews over her Zoom phone line and would like a script that fetches the audio, the written transcript and any messages left while she was out. Before writing it, she checks which permission her app must request.

In Anthropic's knowledge-work-plugins repository, the partner-built Zoom plugin keeps a Classic OAuth Scopes reference that maps each scope, or named permission, to its APIs. It puts what she needs under `phone:read` ("View your phone information"). For recordings, the listed APIs are Get user's recordings, Download a phone recording and Download a phone recording transcript. For voicemail, they are Get user's voicemails, Get voicemail details, Get user voicemail details from a call log and Download a phone voicemail. Her script can list recordings with the first API and then download the audio and transcript with the other two, all under that one scope.